Omar runs developer tooling for a logistics company. He wants tool approvals in Claude Code to be decided by the organization's rules, and he has found that engineers' skills can skip prompts by listing tools in their `allowed-tools` frontmatter field.

The managed setting `allowManagedPermissionRulesOnly` addresses this. Once his organization sets it in managed settings, Claude Code ignores `allowed-tools` in project skills and personal skills, as well as in certain other sources. For project and personal skills, this requires Claude Code v2.1.282 or later, so Omar should confirm that engineers run at least that version.

The listed tools are not blocked outright. A tool that an affected skill names goes through the organization's managed rules and the normal permission prompt.